Gusto is a plugin listed in the Claude marketplace on claude.com under the tagline "Query and analyze your Gusto data." It connects Claude to a user's Gusto account. With that connection in place, the user can query the payroll and people data held in the account and analyze it from within Claude. The marketplace page carries an "Add to Claude" link for the plugin.